A junior developer at a municipal library system has the live-help script loading on the patron page. Now a button elsewhere on the page has to begin the shared view later, and he is unsure where to get the object that controls it.

The Zoom plugin's customer support co-browsing guide (GitHub repository anthropics/knowledge-work-plugins) initializes the Zoom Cobrowse SDK with `ZoomCobrowseSDK.init(settings, callback)`. The callback receives `{ success, session, error }`, and on success the guide stores `session` in a variable declared outside it:

```javascript
let sessionRef = null;

ZoomCobrowseSDK.init(settings, function({ success, session, error }) {
  if (success) {
    sessionRef = session;
    // attach listeners with session.on(...)
  }
});
```

The `settings` argument is the configuration object, holding options such as `allowAgentAnnotation`. The `session` object is what event listeners attach to, and keeping it in `sessionRef` lets a later click handler start the session.